Clinical Trial Forecast, Anthropic's Claude Science skill, places three constraints on its run folder, the directory holding `uploads/` and `outputs/`. Files have to be copied in, because the run ignores symbolic links and hidden files. The folder's full path may contain only letters, digits and the characters `. _ - /`. Each trial needs a new run folder, because a run resumes from whatever it finds in `outputs/`.